**A pause event arrives before the run ever worked**

An event log that shows `workflow_run.status_idle` ahead of any `workflow_run.status_running` fits a known case in the Claude Managed Agents beta. If the session's budget was already reached when the agent launched its workflow run (one execution of the agent's multi-agent program), the run begins paused. You get a run paused at the budget moving by raising the budget or removing it, unless an interrupt paused the run as well. The name of this paused state is idle.